**Q: Schema mismatch on Claude Sonnet 5.6. What do I get back?**

It depends on where you call the model. Claude Sonnet 5.6 and Claude Opus 5.6 use Structured Outputs v2, under which the API doesn't guarantee that a response matches your schema. When a response can't match, it ends with `schema_enforcement_failed`, a new stop reason (the value that reports why a response ended). Amazon Bedrock is the exception: Anthropic's changelog entry of Dec 21, 2026 said that on Bedrock you get a 400 error instead, "for now." That wording describes Bedrock's behavior as of that date.